**Switching off multi-agent runs for a whole company**

Olu administers Claude Code for a game studio. Until the team has agreed on how to use them, he wants nobody launching the workflows that Claude writes and staffs with agents. So far he has only posted a request in chat.

The setting he needs is `disableWorkflows`. It turns off dynamic workflows, and the bundled workflow commands too, for everyone the settings reach. It's a Boolean that defaults to `false` and may go in any settings file. Placed in managed settings, which an organization deploys, it reaches the whole studio:

```json
{
  "disableWorkflows": true
}
```

When Olu later changes the value to `false`, that doesn't force workflows on. `false` behaves the same as leaving the key unset, so each person's workflows then follow their `enableWorkflows` setting and their plan's default.